The `routes` field is the one required setting of `mcp-proxy`, the proxy in the Claude Enterprise MCP tunnel stack. It is a map: each key is a route name, and each value is an address written as `scheme://host:port`. The address ends at the port, since a path is not part of the format. Because `routes` has no default value, the operator has to supply the map.